**Relative-path plugin source**

A relative-path plugin source in a Claude Code `marketplace.json` is a string that names a directory inside the marketplace. It resolves from the marketplace root, the directory that contains `.claude-plugin/`. The string must start with `./`, unless it is a bare name under `metadata.pluginRoot`, the directory that bare plugin source names resolve under. The value `"."` on its own means the root itself.

```json
{ "name": "formatter", "source": "./plugins/formatter" }
```